**Holding back balance validation during an unfinished TRES Finance commit**

A TRES Finance commit collects on-chain data asynchronously, so balances may not be ready when a user asks to validate them. One proposed safeguard is a check in the `tres-asset-balance-validation` skill that either declines to run or warns the user for as long as a commit is underway. The proposal complements another one, not implemented in v1, in which the collecting skill would optionally wait until the commit completes. Both halves are outlined in tres-data-collection-commit, a skill in the TRES Finance plugin.